**A default shortcut for people who never picked one**

Priya looks after the laptops at a design studio. The key combination that opens Claude's Quick Entry clashes with one her illustrators use all day, and she has been walking from desk to desk to change it.

The studio runs a third-party (3P) deployment of Claude Desktop, so one setting does the job. Version v3.1623.0, released 2026-10-20, added `quickEntryDefaultShortcut` for these deployments. It sets the Quick Entry shortcut, and the value `off` means no shortcut at all. Priya can put a combination that is free into the setting, or set it to `off`.

The setting applies to users who have not chosen their own shortcut in Settings. An illustrator who already picked a shortcut there is outside its reach.